**`AsyncStreamResponse` from asynchronous auto-pagination in the Anthropic Java SDK**

`AsyncStreamResponse` is what `autoPager()` returns when the Anthropic Java SDK's asynchronous client is used. `autoPager()` walks all results across all pages, and the items are consumed with `subscribe`. The page itself comes first, as a `CompletableFuture<BatchListPageAsync>` from `client.async().messages().batches().list()`:

```java
CompletableFuture<BatchListPageAsync> pageFuture = client.async().messages().batches().list();

pageFuture.thenAccept(page -> page.autoPager().subscribe(batch -> {
    System.out.println(batch);
}));
```

The lambda given to `subscribe` receives each message batch.